A few well-argued recommendations serve a slow Claude API project better than an exhaustive catalog, since the majority of latency levers do not fit any one workload. Each lever that makes the list comes with its reason. A paid lever that fits stays on it, marked as costing more, because hiding it is as wrong as pushing it. The selection follows from where the application's wait actually occurs, such as many model calls in one loop or long visible output, which is the workload's shape.